**Q: I've been thinking about my Zoom Video SDK share handler on Windows. It subscribes on both start and resume, so how do I keep it from subscribing to the same share twice?**

Track which shares are already subscribed. The Canvas API example in the Windows Video SDK guide of the Zoom plugin, a partner-built Claude plugin in Anthropic's knowledge-work-plugins repository, keeps a map keyed by share action, the object representing one specific share stream:

```cpp
std::map<IZoomVideoSDKShareAction*, bool> activeShares_;
```

Before subscribing, it skips any share action already in the map:

```cpp
if (activeShares_.find(pShareAction) != activeShares_.end()) {
    return;
}
```

It adds an entry only after `subscribeWithView` returns success, so a failed attempt isn't recorded:

```cpp
if (ret == ZoomVideoSDKErrors_Success) {
    activeShares_[pShareAction] = true;
}
```